An identity engineer finds that the tokens issued by her company's Microsoft directory don't list which groups an employee belongs to. The company keeps that information in an internal directory, and she needs group-based access rules for the Claude add-in in Office to work.

Her server is the Python reference for the Claude in Office `/bootstrap` endpoint, in Anthropic's `anthropics/financial-services` repository. It reads group membership from the `groups` claim, a field in the caller's Entra ID token, and its `RULES` table can name groups.

When a tenant doesn't emit the `groups` claim, the README says to swap the `groups = ...` line in `app.py` for a lookup against the organization's internal directory. She edits that line so that membership comes from her company's directory. Apart from this case, `app.py` should not need edits, because customization lives in `config.py`.